**Drift watchpoints in the Zoom Phone call handling API**

"Drift watchpoints" is the heading under which the phone skill reference of the Zoom Plugin, a partner-built Claude plugin for Zoom integrations, warns about places where the Zoom Phone call handling API can shift or disagree with itself. Two warnings concern names and values. Enum and action values may evolve, so a value that code relies on is not guaranteed to stay fixed. Routing field names also differ between sections of the docs and old implementations.